**To continue a chat I replay the old assistant messages into my `query()` prompt stream. That's the normal way, right? It started printing a warning.**

That approach is deprecated. Claude Agent SDK for TypeScript 0.3.345 deprecated passing `assistant` or `compact_boundary` messages to a `query()` prompt stream or to `streamInput()`. As of that release they produce a warning, which is what you're seeing, and a later release will refuse them outright.

Use `resume` to continue a chat. Remove the code that feeds `assistant` and `compact_boundary` messages into the stream, and switch to `resume` before you upgrade to the release that refuses those messages.